**Shared shell state across `bash` calls**

The shell in a Claude Managed Agents cloud environment is shared by all the scripts of a thread when the session uses async tools (beta). The working directory and environment variables can carry over from one `bash` call to the next, even across scripts. The shell can restart at any time, however, so don't rely on either.